**Q: Where do part revisions, routings, BOMs and contact details come from when Claude for Manufacturing is hooked up to Infor M3?**

None of them come from M3, and the Claude for Manufacturing plugin gives each a fallback.

- **Part revision** is not on the M3 item record. It is taken from wherever the plant profile's `### ERP scope` says it lives, either an item-ID suffix or the drawing.
- **Routings and BOMs** (bills of materials) are not exposed by the M3 server. They come from the routing or BOM export, as they would for an Oracle NetSuite account without routings licensed.
- **Customer and supplier contacts** are absent from the search output, so they come from documents or are asked for.